The `stripe` skill in Windsor.ai for Finance, Windsor.ai's plugin for Claude, analyzes Stripe payments and subscriptions through Windsor.ai and also creates customers and subscriptions. Its description directs it at user questions about Stripe charges, revenue, refunds, fees, payouts, balance and invoices.